"Lay the foundation" is the first step in Anthropic's three-step approach to AI adoption in life sciences. In this step, organizations begin by building a solid base made up of strategy, stakeholder alignment, and governance. It comes before the other two steps, "Launch a pilot" and "Scale impact," in Anthropic's Enterprise AI Transformation Guide for Life Sciences.